Late one night, a line cook named Priya notices an unfamiliar value in her test results and wants someone to tell her whether she is ill and what treatment to start. Her athenahealth medical record is already linked to Claude through the athenaPatient MCP connector, so she considers asking there.

The athenahealth (beta) listing on the Claude marketplace sets a clear limit on that request. It says: "Claude helps you understand your existing records; it doesn't diagnose conditions or make clinical decisions, and always points you back to your care team for medical advice."

Priya can ask Claude to explain the lab result, since that is a matter of understanding a record she already has. Naming an illness or choosing a treatment falls outside what the listing describes, and for that medical advice Claude directs her to her care team.